**When in a Claude API prompt-optimization project should I test whether the eval is sensitive enough? I figured it would become obvious as results come in.**

Waiting for results is the expensive route, since you may pay for several rounds before learning that the eval is too coarse to see the effect. Check resolution at two points. The first is ahead of the first full pass over the case set. The second is ahead of round 1 of the hillclimb, the series of rounds in which you change the prompt and rescore it. The core of the check is comparing the eval's noise floor with its headroom (ceiling minus baseline) and with the smallest improvement you would act on.